The build machines that a release engineer looks after are a mixed set. Some run x64 processors and some arm64, and some use the glibc C library while others use musl. He wants to know whether he must pick a different sandbox component for each combination.

With Anthropic Sandbox Runtime (srt), he does not choose by hand. On Linux, srt blocks Unix socket creation with a seccomp BPF (Berkeley Packet Filter) syscall filter. The package ships a static binary called `apply-seccomp`, built for x64 and for arm64, with that filter compiled in.

The filter is architecture-specific, so srt automatically detects the system's architecture at runtime and uses the matching `apply-seccomp` binary. The filter is also libc-independent, so the binary works with both glibc and musl. Only the processor architecture decides which binary runs on each machine.